**Who owns a group when there are several linked orgs?** *Experienced with RBAC, new to Claude Enterprise. Trying to model this in our sync job.*

The parent organization owns it. In Claude Enterprise, groups belong to the parent organization, and the linked organizations under that parent share them. Model them at the parent level, not per organization.

Two Enterprise Admin API key scopes act on these shared groups. `read:rbac_groups` reads groups and their members. `write:rbac_groups` creates, renames, and deletes groups, and adds and removes group members. For that reason the group scopes are among the few that can reach beyond the organization where the key was created. A sync job that both reads and edits groups needs both scopes, since the write scope doesn't cover read endpoints.